A chat application might shorten an old user message, swap in a new tool definition on turn five, or refresh its system prompt between calls. On Claude Haiku 5.5, each of these edits affects any thinking block (a content block holding the model's reasoning) that comes after the changed content. Such a block is valid only while the `system` prompt, the `tools`, and all prior messages in the Messages API request match what preceded it originally. The practice that preserves validity is keeping the conversation append-only.